Each spring, Amara, who analyses crop prices for a farming cooperative, needs last year's chart again with fresh figures. She would like to copy it, swap the numbers and adjust its setup, and she asks whether Claude can do more than build a chart from nothing.

Among the ten tools of the Flourish Connector, the Claude plugin that makes editable charts in a user's Flourish account, five have create, duplicate or update in their names:

```
flourish_create_visualisation
flourish_duplicate_visualisation
flourish_update_visualisation_data_bindings
flourish_update_visualisation_data
flourish_update_visualisation_settings
```

There is one create tool, one duplicate tool and three update tools, which name data bindings, data and settings separately. Going by the names, Amara's copy matches `flourish_duplicate_visualisation`, her new figures match `flourish_update_visualisation_data`, and her setup changes match `flourish_update_visualisation_settings`. According to the plugin's listing, final polish and publishing stay under her control in Flourish.